A backend developer named Ingrid has been asked to support a fitness studio's Linux app that streams classes through Zoom. She wants to know which secrets and values must be in place before a user can enter a class, and where each one lives.

The Zoom plugin's Video SDK Linux preflight runbook, published in Anthropic's knowledge-work-plugins repository, answers under "Confirm Required Credentials." The Video SDK app credentials, meaning the SDK Key and Secret, are stored server-side. The session JWT token, which is the session token obtained before joining, is generated by the backend. Three session fields are resolved before the join: `sessionName`, `userName` and the role type.

These items matter for troubleshooting too. The same runbook traces a join that fails immediately to an invalid or expired token or a session field mismatch. Ingrid keeps the key and secret on her server and issues the token from there.